**Q: I like the landing page Claude made, but I want to try a totally different concept. If I edit my original prompt, will I lose the first version?**

You keep it. Editing an earlier message in a Claude chat creates a different version of that chat, and the new version has its own artifacts (the designs, documents, and other work Claude opens beside the conversation). Your previous work isn't lost.

That makes editing an earlier message a good fit when you want to explore another direction. Go back to the message where you asked for the landing page, rewrite it with the new concept, and send it. If you only want to adjust the existing page, ask Claude to change that artifact.